While reviewing a colleague's automation script, Nadia spots `--allowedTools "Bash(git commit*)"` in a `claude -p` command. The intent was to let Claude Code make ordinary commits and nothing more, and she suspects the pattern is wider than that.

She is right. The `--allowedTools` flag uses Claude Code's permission rule syntax, where the space before the `*` changes what matches. Without the space, `Bash(git commit*)` also matches `git commit-tree`, a different command. With a space and then `*`, the rule `Bash(git commit *)` matches `git commit` whether or not arguments follow it, so a bare `git commit` is still covered.

Her suggested fix is one character:

```bash
claude -p "Look at my staged changes and create an appropriate commit" \
  --allowedTools "Bash(git commit *)"
```